Varying release schedules, a reduced set of features and model IDs prefixed with `anthropic.` all point to one service: Amazon Bedrock, where AWS is the partner running Claude. It is easy to mistake this for Claude Platform on AWS because both involve AWS, yet they are distinct. On Claude Platform on AWS the operator is Anthropic, whereas on Bedrock the operator is AWS.